**Catching changes that break the prompt cache**

An edit made while trimming Claude API costs, or at any time afterward, can stop prompt caching from hitting. Tracking the cache hit rate throughout and beyond the optimization work reveals such regressions. One option needs no code: the Claude Console displays how tokens split between cache reads and cache writes. The other is to log two values from every response and follow the ratio, as in this Python SDK snippet where `r` is a `client.messages.create(...)` response:

```python
reads = r.usage.cache_read_input_tokens
writes = r.usage.cache_creation_input_tokens
```